**60 write requests per minute in the Plugins API**

A Claude Enterprise organization gets 60 requests per minute for all Plugins API calls that create, change or delete something, counted together across the whole organization. A job that changes the served version of many Plugins therefore competes with the organization's other creating and deleting calls, because Update Plugin, `POST /v1/organizations/plugins/{plugin_id}`, falls under that shared limit.